A script at a DevOps chatbot company copies Anthropic's risk labels straight into every finding it sends back, even when reviewers decide that the usage was fine. In one investigation, reviewers confirm misuse that doesn't match the label they were given.

In Enterprise Frontier Safeguards (beta), the response file for a Safety Case (a request to investigate messages) ties `policy_categories` to `determination`.

With `no_violation`, leave `policy_categories` out or send an empty list. Echoing the labels back there makes the file invalid.

With `violation`, send one to four categories that the team confirmed, with no value repeated. Take them from the Safety Case's own `policy_categories`, or use `other` if none fits. The mismatched finding would contain:

```json
"determination": "violation",
"policy_categories": ["other"]
```